**Q: Two quick ones: can a single Claude request talk to more than one MCP server, and can MCP tools return pictures, or only text?**

Yes to several servers, and yes to images. The MCP connector, the beta Messages API feature that reaches remote Model Context Protocol (MCP) servers without a separate client, can connect to multiple servers in one request. Add one entry per server to the `mcp_servers` array, give each a unique `name`, and add one `mcp_toolset` in `tools` for each name. The connector can also get images from MCP tools, for example charts and screenshots, so tool output is not limited to text.